**Q: When is a second scaffold on an ELA task justified?**

Only when it works in a different way from the first. The ELA rules in Anthropic's `k12-lesson-differentiation` skill, which builds tiered versions of a lesson, instruct Claude to choose a primary scaffold before anything else. A second one is added only if it contributes "a genuinely different mode." The example given is a visual organizer paired with a linguistic frame: one is a visual support and the other is a language support.

The test for dropping the second scaffold is whether it asks the student to do the same mental work as the primary one. If it does, it is removed. Either way, a task stays within the skill's cap of 1–2 embedded scaffolds.